Kwame's backend already calls Claude with a Developer API key. When he adds a call that starts a saved Claude Code job, he reaches for the same key out of habit, and it is the wrong credential for this call.

The experimental Claude Code routine fire endpoint does not use Claude Platform credentials, meaning an access token or a Developer API key. It authenticates with a token made for one routine (a saved prompt, repositories, and connectors) in the Claude Code web UI at claude.ai/code/routines. The token begins with `sk-ant-oat01-` and is sent like this:

```http
Authorization: Bearer <token>
```

The scopes differ as well. Claude Platform credentials cover a workspace or an organization, while a routine token covers a single routine and has no read access. Kwame generates a token for his routine and sends it in place of the key.